A memory import into Claude starts from text that your old AI service writes out, so it helps to get everything in one chat and in a form that is easy to copy. That means one code block, entries shaped as `[date saved, if available] - memory content`, your own wording kept verbatim where possible, nothing summarized, grouped, or left out, and a closing confirmation of whether more entries remain. Anthropic recommends a prompt that asks for exactly this, and Claude's import flow displays it.